Create and review is the second stage of the enterprise lifecycle for Agent Skills, the instruction directories that Claude uses. The author follows Skill authoring best practices. The organization requires a security review based on its review checklist, and it requires an evaluation suite before approval. Separation of duties also applies at this stage: Skill authors should not act as their own reviewers.